**How bad can automated mail really get in a small business inbox?**

One case in the Gmail inbox traps guide from Anthropic's Small Business plugin shows how far it can go. In that inbox, 201 inbound threads arrived over fourteen days, and none of them was human correspondence. They were storefront and processor notices, plus other automated mail such as newsletters, onboarding drips, ad-credit promotions, sign-in notifications and one-time passwords. The business did have real inquiries, but all of them sat under the Gmail label `Leads` and none were loose in the inbox. These figures describe a single inbox over a single two-week window.